`oauth.callbackPort` is an integer in a `managedMcpServers` entry, the managed-configuration list of MCP servers in Claude Desktop on 3P. It sets the port of the redirect that completes OAuth sign-in for that server. Set it only if the identity provider requires the redirect port to match exactly. Entra accepts any port, so an entry that signs in through Entra can leave `oauth.callbackPort` unset.